**Q: What does `none` mean for `safeguards_storage` on an Anthropic Workspace? My older copy of the `ant` CLI never showed that value.**

The value `none` is for zero data retention. Anthropic's `ant` CLI added it to the Workspace `safeguards_storage` setting in version 2.22.0, released on 2026-12-18, and it was the only change listed for that release. A copy of the CLI older than 2.22.0 predates the addition, which would explain why you didn't see the value there. Upgrade to 2.22.0 or a later release to have a CLI that includes it.